List Slack Channels (`GET /v1/organizations/claude_tag/slack_channels`), part of the beta Claude Tag organization API in the Claude API, is not a directory of everything in a Slack workspace. It reports only the channels that are set up and omits every channel that is not. The complete list of a workspace's channels is held by Slack, so an integration that needs all of them has to get that list from Slack.